"This asset has eleven prior records" and "the sister machine has no bearing history" are both claims about a query result, and the Claude for Manufacturing breakdown-diagnosis skill reports that both have been wrong when written from memory. Its remedy is that counts come printed from a filter and absences name the empty filter. Claude is told to run two queries in code, one on the asset's ID and one on the symptom's own words across all assets of that model. The returned work order numbers go into the figures block (`../../shared/computed-figures.md`).